**Comparison: Claude's tool calls with and without async tools**

Async tools are an Anthropic feature launched on December 9, 2026, for Claude Opus 4.8 and newer models. They change what happens between the moment Claude calls a tool and the moment the result comes back.

*Without async tools.* Every tool call is a pause. Claude does not continue until it has the result, so one slow tool holds up the remainder of the task.

*With async tools.* The developer's application can inform Claude that a result will arrive later. On a supported model, Claude then moves to other work, and a build or test run can finish while the task keeps advancing.

Anthropic's example makes the contrast concrete. A user wants a 20-minute test suite run and some unrelated release notes written.

| | Without async tools | With async tools |
|---|---|---|
| While the tests run | Claude waits | The application reports that the tests are still running, and Claude writes the release notes |
| When the tests finish | Claude gets the result and continues | The application sends the results, and Claude can look into any failures |

The difference shows up when a wait can be filled with other work. Anthropic lists test runs, analysis of large datasets, and searches across many documents as good uses, on the condition that Claude has other work available while those calls are in progress. In the example, the release notes supply that other work.